`client.Beta.Vaults.Credentials.MCPOAuthValidate` is a beta method in the Anthropic Go SDK that runs the MCP (Model Context Protocol) OAuth validation for a credential in a vault. It takes a context, the `credentialID` string and an `anthropic.BetaVaultCredentialMCPOAuthValidateParams` value. The request it sends is POST /v1/vaults/{vault_id}/credentials/{credential_id}/mcp_oauth_validate, and the result is `*anthropic.BetaManagedAgentsCredentialValidation`.

```go
client.Beta.Vaults.Credentials.MCPOAuthValidate(ctx context.Context, credentialID string, params anthropic.BetaVaultCredentialMCPOAuthValidateParams) (*anthropic.BetaManagedAgentsCredentialValidation, error)
```